**Q: Who's Courtroom5 actually meant for?**

The Courtroom5 listing in the Claude marketplace says that the plugin is built for self-represented people in civil matters, and it names three groups directly:

- homeowners facing foreclosure
- employees fired in retaliation
- defendants in debt collection lawsuits

The list is open-ended, because the listing adds "and others priced out of legal representation." Self-represented means appearing in court without an attorney, which the listing says describes 80% of civil litigants. A person sued over a debt, for example, falls within the stated audience, as does a homeowner handling a foreclosure alone. Courtroom5 serves these users with three tools: `case_intake_assessment`, `deadline_calculator` and `next_step_guidance`.